**Q: My services run on Azure. Can they call the Claude API with their Azure identity, or do I have to give them a key?**

They can use their Azure identity through Workload Identity Federation (WIF), which trades a token from your identity provider for an Anthropic credential. On Azure, the provider is Microsoft Entra ID. Your workload first obtains a JSON Web Token (JWT) issued by Entra. It then presents that JWT to Anthropic at `POST /v1/oauth/token` and receives a short-lived Anthropic access token of the form `sk-ant-oat01-...`. The Anthropic token is what the workload uses to call Claude. The Entra JWT is the input to the exchange.